**Workloads that call for caching a Claude prompt in pieces**

Large retrieved documents, a set of several tools, or a chat that runs long and has to keep its context all point toward the same design on the Claude API. So does any application that wants to tune each portion of its prompt on its own terms. The design gives tool definitions, instructions, RAG context and conversation history one `cache_control` marker apiece, so each is cached as a distinct segment. In prompt caching this is the use of multiple cache breakpoints.